An on-call engineer is tired of investigating alerts that turn out to be last month's problem again. She asks what an automated first responder would actually do, step by step, and where a person would still come in.

At Insight Health, as Anthropic described in September 2026, two agents shared that work: Claude Tag (beta), which puts Claude in Slack, and Zeus, Insight Health's own agent. When an alert arrived, they queried production data, checked it against the code and recent deploys, and compared past tickets, reporting progress in the Slack thread. After finding the root cause, they opened a draft PR (pull request) and monitored the tests. An engineer then reviewed and merged. Claude Tag's channel memory let it recognize a new complaint as a known issue with a fix pending, recall investigations from weeks earlier, and follow standing instructions unprompted.